**Questions and answers: what surrounds the payroll-prep skill**

*Which supporting files come with payroll-prep?*

The skill, which belongs to Anthropic's small-business plugin, has five reference files:

- `reference/timesheet_intake.md` covers the Gusto pull, spreadsheet upload, and roster and period setup.
- `reference/anomaly_rules.md` gives every check, its threshold and how it is worded.
- `reference/run_sheet_format.md` describes the run sheet layout and the totals block.
- `reference/books_sync.md` explains journal entry structure and job-cost allocation.
- `reference/gotchas.md` collects the mistakes that shortchange a person or double-pay a period.

*Does it need a payroll connector?*

It does not. A spreadsheet going in and a validated run sheet coming out is one of the skill's designed paths. That path also applies when a connected payroll system reports employees yet returns none. Claude is then told to stage nothing from that system and to say it is not delivering, since a connected badge is not data.

*Can an owner bring a different tool?*

The named connectors are tested paths, and others can be added. Claude offers `build-connector`, which checks the connector directory before anything else, uses Zapier otherwise, and never hand-builds against a raw API. The new tool then works as an optional connector under the same approval gates.

*What can Claude suggest once a run is done?*

Three neighbors are named. `/plan-payroll` handles the forecast and invoice chase before the next run when cash was the concern, `cash-flow-snapshot` shows the run's effect on the next 30 days, and `/tax-prep` applies as quarterly estimates or 1099s come due. Claude makes no more than three offers and leaves out any the owner turned down earlier in the session.